**Shuffling the host order or picking a new path should avoid a conflict in a Claude Tag Bundle, right?**

Order never helps, and a new path helps only sometimes. The Claude Tag API (beta, Claude Enterprise organizations only) returns `409` on an add or update in two cases within one Bundle. First, your credential has exactly the same hosts and path prefixes as another credential that isn't read-only; the comparison ignores order, but different prefixes avoid this case. Second, your credential covers a host that a read-only credential covers. There, paths are irrelevant, so changing `path_prefixes` won't clear it. A read-only credential is one with `read_only` set to `true`, which the API can read but people change or delete in claude.ai.